**The Claude Sonnet 4 checklist measured against Claude Sonnet 4.5**

The Claude Sonnet 4 checklist for migrating Messages API code to Claude Sonnet 5.6 differs from the Claude Sonnet 4.5 checklist in three places. It adds a step to update the text editor and code execution tools. It adds another to handle the context window stop reason. It leaves out the step to replace the `output_format` parameter, which the Claude Sonnet 4.5 list includes. The Claude Sonnet 4 steps also cover earlier Sonnet models, such as Claude Sonnet 3.7.